"A recommendation that silently reverses between readings is worse than either version." That reasoning governs what should happen when a customer's answers turn a provisional bid into a no-bid, or the reverse, on a request for quote. The inquiry is scored again, and the change is announced in plain terms along with its cause. The principle and the instruction to Claude both come from `customer-inquiry-intake`, the skill that reads incoming RFQs in Anthropic's Claude for Manufacturing plugin.